**Q: I'm new to the Anthropic Terraform provider. Can it show me the telemetry destinations that already exist?**

Yes. The Anthropic Terraform provider, which is public beta software with the source address `anthropics/anthropic`, has a data source named `anthropic_beta_telemetry_destinations`. A telemetry destination is a registered OTLP/HTTP endpoint that the API delivers traces to. The data source lists these destinations in `items`, a read-only list of attributes with one entry per destination.

```hcl
data "anthropic_beta_telemetry_destinations" "all" {
}
```

All of its arguments are optional, so an empty block like this one is enough. Because the provider is in beta, breaking changes may require updates to your configuration later.